Phase 1 of the Intuition Pumps workflow, "Initial Discovery Questions", takes 5-10 minutes and belongs to the scientific-problem-selection skill in Anthropic's Bio-Research plugin. The skill tells Claude to gather context before applying its idea-generating prompts. Claude is to ask about the user's research field and about what excites them in science: building new tools, discovering fundamental principles, solving practical problems, or understanding dynamic processes. It is also to ask about existing strengths and about constraints, namely the time horizon, the available resources, and whether the project must connect to existing work.